**Q: Where does my API key go when I call Get User for an organization member? I was about to tack it onto the end of the URL.**

Put it in a header. Anthropic's example for Get User (`GET /v1/organizations/users/{user_id}`), the Claude API's beta endpoint for retrieving an organization member by ID, sends the key as a bearer token: the `Authorization` header holds the word `Bearer`, a space, and then the key.

```bash
curl https://api.anthropic.com/v1/organizations/users/$USER_ID \
    -H 'anthropic-version: 2026-10-21' \
    -H "Authorization: Bearer $ANTHROPIC_API_KEY"
```

Here the key is read from the `ANTHROPIC_API_KEY` environment variable, and the only value inserted into the URL is the user ID.